Operating faster from within Claude is the goal that one marketing plugin attributes to its intended users, who are agencies and community managers. Those two groups are the ones the product was designed for, according to its listing in the Claude marketplace. The plugin is Abency, which offers a single connection for managing all of an agency's brands without opening a dashboard.